# Preflight checklist for a first Security posture request

Work through this list before calling the Compliance API's Security posture endpoint for a new organization.

```bash
curl --fail-with-body -sS \
  "https://api.anthropic.com/v1/compliance/organizations/91012d09-e48b-438e-a489-1bebfd8fa6f9/security_posture" \
  -H "x-api-key: $ANTHROPIC_COMPLIANCE_ACCESS_KEY" \
  -H "anthropic-version: 2026-10-21"
```

**Request shape (failure: 400 `invalid_request_error`)**
- The `anthropic-version` header is present and valid.
- The URL has no query parameter of any kind.
- The parent organization has the Compliance API enabled.

**Key type (failure: 401 `authentication_error`)**
- `x-api-key` carries a valid Compliance Access Key. A missing or unrecognized key, or one that is neither a Compliance Access Key nor an Admin API key, is rejected.

**Scopes (failure: 403 `permission_error`)**
- The key holds `read:compliance_org_data` or `read:org_audit`; lacking both is the usual cause.
- If the output should show who attested to a control, the key holds `read:org_audit`, or `read:compliance_user_data` alongside `read:compliance_org_data`. No other key gets `attested_by` filled, and `read:compliance_user_data` by itself is refused with a 403.

**Target organization (failure: 404 `not_found_error`)**
- `organization_id` is a UUID that names an existing, undeleted organization.
- It is a linked organization, not the parent itself and not one under a different parent.
- A single-organization key is used only for its own organization.
- The organization is on Claude Enterprise and has Security posture available. A Claude Console organization does not.
- Its Security posture page has not been turned off.

Two 404 causes remain after every item is checked. The endpoint may not serve the organization even though Security posture is available to it, or availability could not be checked, in which case a later request can succeed. All of these errors arrive in the standard Compliance API error body.